Ten minutes before a client is due in the office, an immigration clinic student can't remember what the clinic told her at the last contact. He needs the answer quickly and doesn't want to contradict earlier advice.

This is one of the stated uses of `/client-comms-log`, a skill in Claude for Law School Clinics, the legal-clinic plugin in Anthropic's claude-for-legal repository. Its description names three occasions for it: logging a call or client email, reviewing a communication log, and asking "what did we tell [client] last time". The skill keeps a dated record of client contact for each case, and that record holds his answer.

It also works alongside two other skills in the same plugin: `/client-letter`, which generates letters to clients, and `/status client`, which produces client-facing status summaries.